A tool loop on the Claude API might show reasoning before Claude's first tool call, reasoning after one of the tool results, or no reasoning anywhere. The application has to accept all of these, handling responses whether or not they carry thinking blocks. The variation comes from adaptive thinking, which makes a fresh decision about whether to think on every request.